# Connector grants in `anthropic_beta_rbac_role_permissions`

The `anthropic_beta_rbac_role_permissions` data source in the Anthropic Terraform provider lists a role's permissions, and four of the five resource kinds it reports concern connectors. They differ in the actions they can carry and in the fields that identify them.

Three kinds of action apply to connectors. Tool-access actions are `use` and `always_allow`. The scope action is `grant`, which means that the role may receive the named OAuth scope when tokens are minted for the connector. Authentication-method actions are `interactive` and `managed`.

The two narrow resource kinds accept one kind of action each. A `connector_tool` grant carries a tool-access action and is identified by `connector_id` together with `tool_name`. A `connector_scope` grant carries `grant` and is identified by `connector_id` together with `scope`.

The two broad kinds accept all three. A grant on `connector` or on `all_connectors` may carry a tool-access action, the scope action or an authentication-method action. `connector` has a single identifier, `connector_id`, whereas `all_connectors` has no fields at all. The fifth resource kind, `organization`, is identified by `organization_id`, the UUID of the organization.

The `scope` field deserves care when it is read. It holds the OAuth scope that the permission names, but a scope containing characters outside `[a-zA-Z0-9_-]`, or colliding with a reserved form, is shown server-encoded in a stable `{prefix}_{32-hex}` form. This is the rule that also governs `tool_name`. OAuth scopes routinely include `:` and `/`, and for that reason most of them appear encoded.